Reaching a Model Context Protocol (MCP) server over stdio from Ruby takes three steps with the `mcp` gem: describe how to start the server, wrap that transport in a client, and connect. For a server launched by `command` (such as `ruby`) with its script path as the argument, the MCP client tutorial writes:

```ruby
@transport = MCP::Client::Stdio.new(command: command, args: [server_script_path])
@mcp_client = MCP::Client.new(transport: @transport)
@mcp_client.connect
```

The classes involved are `MCP::Client::Stdio` for the transport and `MCP::Client` for the client.